Buyers on a secondhand bicycle site paste two listing photos and ask which frame looks more worn. The prompts say "the other bike" and "that one", and follow-up questions get muddled.

With several images in one Claude API request, the recommended practice is a short text label ahead of each image: `Image 1:`, `Image 2:`, and onward. The prompt and later turns can then name a picture. In the Python SDK, the `content` list alternates label and `image` block, and ends with the question. Here `image1_data` and `image2_data` hold base64-encoded PNG data.

```python
import anthropic

client = anthropic.Anthropic()
message = client.messages.create(
    model="claude-opus-5-6",
    max_tokens=1024,
    messages=[
        {
            "role": "user",
            "content": [
                {"type": "text", "text": "Image 1:"},
                {
                    "type": "image",
                    "source": {
                        "type": "base64",
                        "media_type": "image/png",
                        "data": image1_data,
                    },
                },
                {"type": "text", "text": "Image 2:"},
                {
                    "type": "image",
                    "source": {
                        "type": "base64",
                        "media_type": "image/png",
                        "data": image2_data,
                    },
                },
                {"type": "text", "text": "How are these images different?"},
            ],
        }
    ],
)
print(message)
```